Excel workbooks (.xlsx, .xls, .xlsm), PowerPoint decks (.pptx, .ppt) and Jupyter notebooks (.ipynb) are among the files that Anthropic says Claude Cowork understands. The list extends to Word (.docx, .doc), PDF (.pdf), plain text (.txt), Markdown (.md), HTML (.html), JSON (.json), CSV (.csv) and TSV (.tsv). YAML (.yaml, .yml), XML (.xml) and TOML (.toml) make up the data and config group, and common image formats such as .png, .jpg, .jpeg, .gif, .svg and .webp are covered. For viewing further file types, Cowork users can turn to plugins.